**Finishing a tutorial that ran out of output tokens**

A generated tutorial breaks off halfway through a step. The application can send the Claude Messages API the original prompt again, then everything received so far as an `assistant` message, then a `user` message reading "Please continue from where you left off." Each new piece is added to the gathered text. A limit keeps the process bounded, for example 3 attempts with `max_tokens=4096` apiece. Requests with Resumable Messages (beta) enabled are an exception: text can go missing, so the turn should be resumed. Otherwise, the signal to keep going is `stop_reason` equal to `max_tokens`.